Opinions in the `/claude-api hillclimb` workflow cover a narrow area. While improving a Claude-powered app against a fixed eval, it insists on measurement discipline (reading transcripts, attributing effects to changes, recording attempts, not tuning on scored cases) and on treating the test-set delta versus the starting point as the result. Everything else belongs to the user, including what is in scope to change, which change to try next and whether to spend another round.